Mastering an album takes a while, and a musician using an audio service written in Go presses Cancel partway through. The backend kills the job and sends nothing further, which leaves the agent's call without an answer.

The mastering step is a custom tool, one that the client's own code answers, in a Claude Managed Agents session with async tools (beta, header `managed-agents-2026-04-01`). Ending such a call early takes two steps, whether the user asked or a time limit ran out. First, halt the work in the service's code. Second, send a `user.custom_tool_result` event flagged as an error: `IsError` set to `true` in Go and C#, `isError` in Java and PHP, and `is_error` otherwise. Its text states that the client stopped the call and whether the outcome is known, for example "Stopped at the user's request; no file was produced." A call still awaiting confirmation is denied instead.